Just after installing self-hosted Claude Managed Agents on Kubernetes for a travel-itinerary assistant, a developer finds that the pods meant to run agent commands never start. The log of the `worker` container has this text, with an address after it:

```
refusing to start: this pod can still reach
```

This is a startup check working as designed. A sandbox pod tries connecting to addresses that should be blocked, and it doesn't start if a connection succeeds. Whatever `egress.mode` is set in `cma-values.yaml`, it tests the cluster's API Service and cloud metadata services, so even `publicInternet` installs can hit the message. The `closed` and `gateway` modes test further addresses.

Work from the logged address. Common causes are a network plugin that isn't enforcing policies, a rule of your own that opens the address, or a DNS server on the node.